**Worked example: one internal knowledge base, two audiences**

An engineering team runs a Model Context Protocol (MCP) server that searches the company's internal knowledge base. The server is inside the private network and can't have a public endpoint. Two requests arrive. A developer is building an agent with Claude Managed Agents and wants it to search the knowledge base. The support staff, who work in claude.ai under Claude Enterprise, want the same searches.

The team first picks the mechanism. An MCP tunnel gives Claude a path to a private MCP server, and a server that can't be exposed publicly is a case that tunnels are meant for.

Next the team sorts the requests by product. The developer's agent falls under Claude Platform, whose MCP tunnels serve apps and agents built with the Messages API or Managed Agents. Those tunnels are in research preview, so the developer requests access to the preview. The support staff fall under Claude Enterprise, whose MCP tunnels serve an organization's members in claude.ai. For them, the team asks the company's Anthropic account team for access.

Finally the team counts tunnels. Although only one MCP server exists, it will be used in both products, and each product needs its own access and its own tunnel. The plan therefore lists a Claude Platform tunnel for the agent and a Claude Enterprise tunnel for the support staff.